**When an Anthropic telemetry destination is disabled, are there detail fields under the reason in Terraform?**

None are listed. In the Anthropic Terraform provider's `anthropic_telemetry_destination` data source, `state.disabled.reason` says whether a caller or the API disabled the destination and, when the API did, why. It has four nested attributes, and the schema shows no fields under any of them:

- `state.disabled.reason.caller`
- `state.disabled.reason.invalid_address`
- `state.disabled.reason.redirect`
- `state.disabled.reason.sustained_failure`

The same is true of `state.enabled`, which also has no fields listed. For a message describing the most recent failed delivery, read `delivery_health.traces.last_error`, which is `null` if no delivery has failed yet.